**Q: Once the competitor list is researched, what does initiating-coverage actually do with it? I'd hate to end up with a pile of profiles and no conclusion.**

It builds a competitive framework and then records insights. In Step 4 (Competitive Intelligence) of the company research workflow in the initiating-coverage skill, from the equity-research plugin of Anthropic's anthropics/financial-services repository, the framework maps competitors on key dimensions such as price, features and scale. It identifies the company's competitive advantages, notes its vulnerabilities, and assesses switching costs and network effects. The step then documents answers to four questions: who the market leaders are, where the company ranks, what its unique differentiators are, and what competitive threats it faces.